**`code_execution` for computation, client bash for local access**

`code_execution` is the Claude API tool that runs in Anthropic's sandboxed environment, and when a client-provided execution tool is also offered, it is the one meant for general-purpose computation. The client tool, bash for example, is meant for the user's local system, files or data. Two system prompt lines state the division:

```text
- Use the code_execution tool for general-purpose computation in Anthropic's sandboxed environment
- Use client-provided execution tools (e.g., bash) when you need access to the user's local system, files, or data
```